**Our lab looks up structures, designs sequences and checks compound databases. How does Claude Science divide that up?**

Each of those jobs has its own plugin in the **Claude Science: Life sciences** set, which is part of Claude Science inside Claude.

- **Structures:** the Protein structure plugin covers AlphaFold DB, EMDB, and RCSB PDB.
- **Sequence design:** the Protein design plugin does this with ProteinMPNN, SolubleMPNN, and LigandMPNN.
- **Compounds:** the Small molecules plugin covers BindingDB, ChEBI, ChEMBL, PubChem, Rhea, and ZINC22.

An RCSB PDB lookup therefore falls under Protein structure, a LigandMPNN design under Protein design, and a PubChem or ZINC22 search under Small molecules.